Grace, an engineering manager at a robotics startup, has a proxy running in front of the company's model provider and a whiteboard full of unordered tasks for getting Claude Code onto it. She wants a sequence in which she can tell that each stage worked before moving on.

Rolling out an LLM gateway, the product that forwards Claude Code's requests to the provider, takes five steps, each with a checkpoint:

1. Confirm that the gateway routes your models.
2. Issue each developer a credential.
3. Test Claude Code against the gateway.
4. Distribute the base URL and credentials.
5. Verify from a developer machine.

In this order, Grace tests Claude Code against the gateway before she distributes anything to the team. The steps assume a gateway that is already deployed and serves the Anthropic Messages API at `POST /v1/messages`.